Someone who wants a Claude project to keep accepting files past the context window limit needs to be on a paid plan. The five plans that include this ability are Pro, Max, Ultra, Team, and Enterprise. On each of them, a growing project can switch to a mode in which Claude retrieves only the relevant material from the uploaded content. That mode is called RAG for projects, where RAG stands for retrieval augmented generation.